**Four mistaken beliefs about the API credits in Claude subscriptions**

Subscribers to Claude Max, Ultra, and Team can link a Claude Console organization and receive monthly credits for the Claude API. Each belief below is wrong, and the correction follows it.

**"Spending the credits will climb my organization up the usage tiers."**
These credits don't count toward reaching a higher tier. Linking an eligible plan raises the organization to at least the Start tier, or at least the Build tier when its monthly credits exceed $200 USD. Beyond that, claiming leaves the tier as it was.

**"If I run out, the extra goes on my subscription bill."**
API usage is never charged to the Claude plan. An organization with no credits remaining sees its API requests stop until the next monthly credits come in. Purchasing credits or enabling auto-reload at `platform.claude.com/spending/billing` gets requests running again sooner.

**"The credits will pay for my Claude Code sessions."**
Claude Code isn't covered. If the organization has only plan credits, Claude Code shows:

```text
Credit balance too low · Add funds: https://platform.claude.com/spending/billing
```

**"Upgrading from Max to Ultra hands me $200 USD immediately."**
The immediate grant is prorated; the full $200 USD then arrives each billing cycle. Google Play subscribers wait longer for the $200 USD credit, which comes by their next renewal at the latest.